Before discarding old turns, an application on the Claude Messages API should confirm that a summary actually exists. Threshold compaction (edit `compact_20260112`, beta `compact-2026-01-12`) can return its summary block with no summary inside. In that situation the conversation has not been shortened and the API pays no attention to the block, so the original messages have to stay in the list. The signal to check for is a `compaction` block whose `content` is `null`.